**Q: We want to switch off one of our organization's Claude API keys for a while and bring it back later. My understanding is that disabling is reversible. Is it?**

It is. In the Claude API's beta organization API, Disable API Key turns a key off until it's enabled again, and Enable API Key turns a disabled key back on:

```
POST /v1/organizations/api_keys/{api_key_id}/disable
POST /v1/organizations/api_keys/{api_key_id}/enable
```

Call the first when you want the key off, and call the second with the same `{api_key_id}` when you want it working again. Be careful not to use the Revoke API Key endpoint, whose path ends in `/revoke`, for a temporary pause. Revoking turns the key off for good and can't be undone.